**Code review: the Streamlit front end of a Claude insurance assistant (Python)**

The pull request adds `app.py`, the chat screen for a support bot that calls the Claude API. It imports `ChatBot`, a class in `chatbot.py` that wraps the Anthropic Python SDK, and `TASK_SPECIFIC_INSTRUCTIONS`, the bot's task prompt from `config.py`. The submitted body of `main()` was:

```python
st.session_state.messages = []
chatbot = ChatBot(st.session_state)
for message in st.session_state.messages:
    st.markdown(message["content"])
```

**Comment 1: seed the history, and do it once.** The assignment is unconditional, and the task prompt never reaches Claude. Guard it, then put the instructions in the first user turn with an assistant acknowledgment after them.

**Comment 2: filter what is displayed.** Customers should not see the two seed messages, so slice from index 2. Tool use blocks have non-string content, and an `isinstance` check leaves them out.

**Comment 3: nothing accepts input.** Read a message with `st.chat_input`, echo it, and write the reply into a placeholder under a spinner.

The revised body:

```python
if "messages" not in st.session_state:
    st.session_state.messages = [
        {"role": "user", "content": TASK_SPECIFIC_INSTRUCTIONS},
        {"role": "assistant", "content": "Understood"},
    ]

chatbot = ChatBot(st.session_state)

for message in st.session_state.messages[2:]:
    if isinstance(message["content"], str):
        with st.chat_message(message["role"]):
            st.markdown(message["content"])

if user_msg := st.chat_input("Type your message here..."):
    st.chat_message("user").markdown(user_msg)

    with st.chat_message("assistant"):
        with st.spinner("Eva is thinking..."):
            response_placeholder = st.empty()
            full_response = chatbot.process_user_input(user_msg)
            response_placeholder.markdown(full_response)
```

**Comment 4: how to test it.** Launch the app with `streamlit run app.py`. Keep SDK calls out of this file. Streamlit is a Python framework, so this layer exists in Python only, and `ChatBot` is the part that can be ported to any language.